**Who decides when Claude loads a skill from an MCP server**

Whether you get asked before Claude loads an MCP server's skill in Claude Code (v2.1.331 and up) depends on the permission mode. A prompt appears when you are in Manual or `acceptEdits` mode. In another mode, a classifier takes the place of most of those prompts, and it decides with no look at the skill's contents. That mode is auto mode, where you can still force approval on each load through an ask rule or **Restrict to Always ask**.